**Q: I figured goodwill gets amortized a bit each year. Is that what the financial-statements skill in anthropics/knowledge-work-plugins says?**

No. The skill, part of Anthropic's finance plugin, says in its balance sheet reference that goodwill is not amortized and is tested for impairment annually, citing ASC 350. It gives rules for several other balance sheet items too. Accounts receivable is shown net of the allowance for credit losses (ASC 326), while property and equipment is shown net of accumulated depreciation. For leases, the skill says to recognize right-of-use assets and lease liabilities for both operating and finance leases (ASC 842).